**What a useful report on a Skill failure contains**

Name the request that was made, state what went wrong, and attach the instructions as they stand. A developer might explain that a regional report came back without test accounts filtered out, note that the Agent Skill does mention filtering, and ask whether the rule lacks prominence. The lapse was seen in Claude B, the agent using the Skill. The detailed account, together with the present `SKILL.md`, goes to Claude A, the expert instance that helps revise it.